**Schema edits compared: breaking and not breaking in the Anthropic Terraform provider**

REVIEW.md in anthropics/terraform-provider-anthropic treats many schema edits as harmless in one direction and breaking in the other.

| Area | Breaking | Not breaking |
|---|---|---|
| Resource types, data sources, arguments, attributes | Removed or renamed rather than deprecated | Adding a resource, data source, optional argument or computed attribute; a deprecation that keeps the behaviour |
| Required or optional | Optional made required; a required one added | Required made optional |
| Validation | Narrowed | Widened; an accepted value added |
| Replacement | `RequiresReplace` added or its condition widened; `ModifyPlan` requiring replacement | Replacement relaxed to an update |

Validation is narrowed when a value is dropped from an enum, matching becomes case-sensitive, a new length, range, pattern or cross-attribute rule appears, or `ValidateConfig` or `ModifyPlan` rejects a value.

Other edits also invalidate a configuration. One is a changed type or shape: string to number, list to set, one object to a list, or attribute `x = {}` to block `x {}`. Others are a value newly required to be known at plan time and a referenced computed or data source attribute removed, retyped or made unreadable. Making an attribute sensitive fails the outputs that expose it; REVIEW.md calls that mild but wants it said.

Forced replacement belongs to a separate class, in which the same configuration plans differently. That class also covers an update or a diff that never converges (a default added, changed or removed, `Computed` dropped, normalization changed) and `Read` turning the same API response into different state.

Behaviour reachable only through something new is not breaking, nor is a fix for what failed for everyone. A fix that only moves the error earlier falls instead under the first of the file's two allowed cases.